# Reference card: models and platforms for OpenTelemetry in the Anthropic SDK

**What the feature records.** With OpenTelemetry, the Anthropic SDK can emit a span (a record of one operation in a trace) for every request it sends and for every tool use that its tool runner runs.

**Status.** Stable.

**Platforms, by provider.** All seven are stable.

| Provider | Platforms |
|---|---|
| Anthropic | Claude API |
| AWS | Amazon Bedrock; Amazon Bedrock (bedrock-runtime); Claude Platform on AWS |
| Google Cloud | Claude Models on Google Cloud (Google managed); Claude Models on Google Cloud (Anthropic managed) |
| Microsoft | Microsoft Foundry |

**Supported models, by family.** There are twenty in total.

| Family | Count | Model IDs |
|---|---|---|
| Fable | 3 | `claude-fable-5`, `claude-fable-5-1`, `claude-fable-5-2` |
| Mythos | 4 | `claude-mythos-preview`, `claude-mythos-5`, `claude-mythos-5-1`, `claude-mythos-5-2` |
| Opus | 7 | `claude-opus-4-5-20251101`, `claude-opus-4-6`, `claude-opus-4-7`, `claude-opus-4-8`, `claude-opus-5`, `claude-opus-5-5`, `claude-opus-5-6` |
| Sonnet | 4 | `claude-sonnet-4-6`, `claude-sonnet-5`, `claude-sonnet-5-5`, `claude-sonnet-5-6` |
| Haiku | 2 | `claude-haiku-4-5-20251001`, `claude-haiku-5-5` |

**Reading the tables.** Two of the IDs carry a date suffix: `claude-opus-4-5-20251101` and `claude-haiku-4-5-20251001`. The remaining eighteen have none. Amazon Bedrock is listed twice because its bedrock-runtime variant counts as a separate platform, and Google Cloud is listed twice because the Anthropic managed and Google managed offerings are counted separately. A service that sends requests to `claude-sonnet-5-6` uses a supported model, and a service that runs on Microsoft Foundry uses a stable platform.